`not found in marketplace`, when Claude Code prints it during a plugin install with no refresh hint attached, most likely means the plugin name is wrong. A refresh hint is an extra line saying your local copy of the marketplace catalog may be out of date or couldn't be refreshed. When that line is absent, open `/plugin` in a Claude Code session, switch to **Discover**, and copy the plugin's name from the list.